**What switching off extra usage does to the organization's spend limit**

Turning extra usage off for an organization does not erase the amount configured on its `organization` spend limit. The figure is retained and takes effect again when extra usage is turned back on. While extra usage is off, the Claude API marks that limit with `false` in a boolean that callers cannot write, and every other kind of limit shows `true` there at all times. The boolean is the `spend_limit` object's `is_enabled` field.